Contract reviews that once took days of back-and-forth emails now finish in minutes for legal teams working with the insurance platform Newfront, according to Anthropic's case study. Time-consuming calls and email chains are no longer needed. The change comes from Newfront's Claude-powered contract review tool, which points out coverage gaps and suggests adjustments for CFOs and legal teams.